The `user-updated` event of the Zoom Meeting SDK for Web is where the Zoom plugin's webinars reference detects a webinar user's role. The handler takes `userId` from the payload and fetches the user with `client.getUser(userId)`. A true `isHost` marks the host, a `userRole` of `'panelist'` marks a panelist, and anyone else counts as an attendee.

```javascript
client.on('user-updated', (payload) => {
  const { userId } = payload;
  const user = client.getUser(userId);

  if (user.isHost) {
    console.log('User is host');
  } else if (user.userRole === 'panelist') {
    console.log('User is panelist');
  } else {
    console.log('User is attendee');
  }
});
```